**Writing 25 tokens instead of 101,000**

To have the cache write just the new text, a short addition has to stay out of the system prompt, going by Anthropic's test of October 20, 2026 on the Claude Messages API. With Claude Haiku 5.5, Claude Sonnet 5.5, Claude Opus 5.5, and Claude Fable 5.1, putting 25 tokens at either end of the system prompt read nothing from the 5-minute cache and wrote all 101,000 tokens. Two positions kept every cached token readable: the end of the newest user turn, and a mid-conversation system message.